**Logging rule for Claude Tag identity tokens**

The logging rule for a gateway or other verifier in Claude Tag's Federated agent access is to record the token's subject and the verifier's decision, and never the token itself. The identity token is the signed JWT that Claude presents to prove who it is. Its subject, the `sub` claim, names the organization and the agent that made the request.